Rosa manages a small customer support team that started using AI tools a few months ago. She wants to run a short training session on working well with AI, but her notes are a patchwork of tips from colleagues. She remembers that the Anthropic Education Report: The AI Fluency Index cited specific behaviors, and she would like all of them in one place instead of rebuilding the set from memory.

Claude Academy has what she is missing. Its tutorial on the behavioral indicators of the 4 Ds of AI fluency offers a full list of the AI fluency behaviors cited in that report. Rosa can open it at https://academy.claude.com/tutorials/the-4-ds-of-ai-fluency-behavioral-indicators and use the list as the outline for her session, so that she covers every behavior that The AI Fluency Index cites.